**Q: My partner litigates at a firm and I'm in-house commercial counsel at a tech company. Would Legal Builder Hub recommend the same starter skills to both of us?**

Only in part. The Legal Builder Hub cold-start interview maps your profile to a starter pack, its recommendation of what to install first, and your two packs share lpm-skills, one of the GitHub registries of community skills that the plugin browses.

For an in-house commercial lawyer in tech, the pack is the commercial-legal plugin plus lpm-skills for matter intake and scope control. For a firm litigator, it is the litigation-legal plugin plus lpm-skills for matter planning and budget. The core plugin differs, and so do the lpm-skills topics paired with it.